**Should I upgrade the Python SDK if my code relies on the old beta Files types?**

*We've had a Claude Files API integration running for a while. It calls `client.beta.files` in Anthropic's Python SDK and uses those response types all over the codebase. Can I just bump the version?*

Hold off until you have migrated away from those types. In Python releases before 1.2.0, the beta namespace's types match what the `files-api-2025-04-14` beta header returns, such as list responses shaped `{ data, has_more, first_id, last_id }`. From 1.2.0, that namespace returns the stable shapes, where a list is `{ data, next_page }`.

So stay below 1.2.0 while you depend on the old types. The same advice applies before TypeScript 0.122.0, C# 12.44.0, Go 1.68.0, Java 2.59.0, PHP 0.45.0 and Ruby 1.67.0.